`workspace_id` is not present in every event of the Claude API's beta webhooks. Session, vault, vault credential and memory store events carry it together with `organization_id`. The data of `user_profile.*`, `external_key.*` and `external_storage.*` events has `organization_id` but no `workspace_id` field. For example, `vault.deleted` includes both IDs, whereas `external_key.failed` has only these fields:

```json
{
  "type": "external_key.failed",
  "external_key_id": "ekey_...",
  "organization_id": "<organization ID>",
  "id": "ekey_..."
}
```

The `id` shown there is deprecated in favor of `external_key_id`.